**Can I tell which of two Claude API betas came out first from the names alone?**

*Comparing `agent-memory-2026-07-22` and `context-management-2025-06-27`.*

Yes, for names that follow the usual `feature-name-YYYY-MM-DD` convention, because the trailing date is the day the beta was released. Read that way, `context-management-2025-06-27`, the name for the context editing beta, points to a release on June 27, 2025. `agent-memory-2026-07-22`, the header value for `/v1/memory_stores` endpoints on the Claude API, points to July 22, 2026. Context editing is therefore the earlier of the two by more than a year. The convention is typical and not a rule, so a name may not always carry a date in that form. Whatever its shape, send the name in `anthropic-beta` exactly as documented.